To save money, the founder of a two-person device venture considers skipping two expensive items: hiring a statistics expert and meeting the regulator early. His generated study document already contains a statistics part and follows FDA guidance, so both seem redundant to him.

The tool he used, the clinical-trial-protocol-skill in the anthropics/life-sciences repository, says otherwise in its own disclaimer. The protocol it generates is preliminary, and the disclaimer states that it is not a substitute for professional biostatistician review. It is also not a substitute for an FDA Pre-Submission meeting. The skill lists both items among the things required before proceeding with a clinical study: a biostatistician has to review the protocol and validate the sample size, and the FDA Pre-Submission meeting has to take place.